**Q: I assumed every new chat in Claude Desktop on 3P starts with blank usage tags, but mine already showed yesterday's client. Bug?**

That's the intended behavior. A new chat, session, or scheduled task starts with the usage tag values that you last chose on that computer. Check them when you switch from one client's work to another's, particularly for a Code session, whose tags can't be changed after it starts. Quick Entry uses those same last-chosen values and doesn't show them, so work started there is tagged without a visible reminder. Usage tags are a beta feature, and tags on chats, sessions, and scheduled tasks require Claude Desktop 19.28495.1 or later.